**Which fields come back in Zoom's daily usage report?**

The example response in the REST API Reports reference of the partner-built Zoom plugin for Claude (repository anthropics/knowledge-work-plugins) shows the Daily Usage Report, `GET /report/daily`, returning a `dates` array. Each entry in that example has five fields: `date`, `new_users`, `meetings`, `participants` and `meeting_minutes`.

```json
{
  "dates": [
    {
      "date": "2024-01-15",
      "new_users": 5,
      "meetings": 25,
      "participants": 150,
      "meeting_minutes": 3600
    }
  ]
}
```

The values are sample data. In the sample, `date` is a string and the other four fields are numbers.